A team lead named Henrik is estimating work for connecting his company's product to AI applications. A colleague has just gone through the command-line chatbot project in Claude Academy's course "Building with the Claude API", where she wrote both ends of the connection, and she has budgeted time for both ends again.

That estimate is probably too large. With the Model Context Protocol (MCP), a real-world project typically implements either an MCP client or an MCP server, not both. The course chatbot includes a client that handles user interactions and a server that manages document operations purely for educational purposes, so that learners see how the two communicate and work together. Henrik's team should first decide which side its project needs, and treat the two-sided course layout as a teaching device instead of a template.